OpenTelemetry is the tracing system that the Anthropic Ruby SDK works with. The SDK emits spans, one for each request that it sends, when the application registers an OpenTelemetry tracer provider. Registration of the provider is done by the Ruby application itself. The resulting spans can then be sent on to an observability platform, where each Claude API request sent by the SDK has its own span.